An environment for Claude Managed Agents (beta) might end up with `unrestricted` network access when its create request says nothing about the network. To avoid that, state the limits explicitly each time you create a cloud environment, naming just the hosts the agent requires. The fields are `networking`, with type `limited`, and the host list `allowed_hosts`, which the Java and PHP SDKs spell `allowedHosts` and the C# and Go SDKs spell `AllowedHosts`. A Python request looks like this:

```python
environment = client.beta.environments.create(
    name="support-agent",
    config={
        "type": "cloud",
        "networking": {
            "type": "limited",
            "allowed_hosts": ["help.example.com"],
        },
    },
)
```